A successful response doesn't prove that earlier reasoning reached the model. After a refusal fallback, a retry in client code or a routing decision carries a Claude Fable 5.2 conversation to a model unable to read its reasoning, the call still goes through, with no charge for the input tokens removed. Reasoning also disappears when a saved conversation is replayed by an account that neither produced it nor is linked to the one that did. In each case the API has dropped Claude Fable 5.2 `thinking` blocks.